**A request seems to have vanished**

Priya maintains an internal dashboard of asks for higher Claude spending caps. Last month it showed one from a contractor named Tom. Today the entry is gone, and she suspects that her sync job dropped it. Tom's contract ended last week, and he was removed from the organization.

Her code is fine. The dashboard reads from the Claude API's List Spend Limit Increase Requests endpoint, `GET /v1/organizations/spend_limit_increase_requests`, which is in the beta organization part of the API reference. This endpoint excludes requests whose requester is no longer a member of the organization. Since Tom left, his request no longer appears in the list.

Priya should therefore read the response as covering current members only. When a count falls after a departure, the exclusion is the first explanation to check.